The `/ip-clause-review` skill in Anthropic's claude-for-legal repository treats its memo as inheriting the status of the underlying agreement, which may be privileged, confidential or both. Claude is told to prepend the work-product header found under `## Outputs` in `~/.claude/plugins/config/claude-for-legal/ip-legal/CLAUDE.md`; that header differs by user role. The memo is to be distributed only within the privilege circle, and the header must be stripped before any external delivery.